**Frequently asked questions: dropped streams in Claude Managed Agents**

*My client lost its connection for a minute. Will reopening the stream give me what I missed?*

No. A Claude Managed Agents session delivers its events over SSE (server-sent events), and SSE offers no replay. A freshly opened stream starts at the present moment. Everything the session emitted during the gap is absent, and nothing tells you so.

*How do I recover those events?*

Combine the live stream with the stored history. In the TypeScript SDK, both calls live under the `beta` namespace:

```ts
const stream = await client.beta.sessions.events.stream(session.id)
const history = client.beta.sessions.events.list(session.id)
```

Open the stream first, because from that point it buffers on the server. Iterate over the full history next, and only then consume the live stream. The two overlap while the stream catches up, so keep the event IDs you have handled in a `Set<string>` and use it to avoid handling an event twice. SDKs in other languages follow the same shape.

*Is a thrown exception the only sign that I need to reconnect?*

It is one of two. The server may close a quiet stream without any error, and the `for await` loop then simply finishes. Repeat the whole open, list and tail sequence whenever the stream throws or ends before you have seen a terminal event, meaning `session.status_terminated`, or `session.status_idle` with a `stop_reason.type` other than `requires_action`.

*Can I skip the reconnect if the session's status is `idle`?*

The status is not enough evidence. A session can be `idle` while its turn is still unfinished. Look at the `stop_reason` on the most recent idle event and decide from that.